**Q: My understanding is that the Mercado Pago plugin for Claude Code has a skill dedicated to checking an integration for quality and security, separate from the one that builds it. Have I got that right?**

You have. In the Mercado Pago plugin, quality and security checks are the job of the mp-review skill. The wizard for products such as Checkout Pro, Checkout API and Bricks is a different skill, mp-integrate. Both are among the four skills that the plugin's one agent routes to, together with mp-webhooks for the HMAC-validated receiver scaffold and diagnostics, and mp-test-setup for test users, credentials and test cards.